Sofia keeps the volunteer rota for a community theatre and made it with Claude. She would like to drop something into the committee's group message that people can click to reach the rota itself, in place of the screenshots she has been posting each time it changes.

Claude supports this with shareable links for artifacts. An artifact is a piece of work Claude creates from a chat, such as a doc, a tracker or a dashboard. A user can share links to view and edit an artifact directly on its own webpage.

When the rota is ready, Sofia shares its link so that others can open it on that page. Because what a user can make and share depends on their plan, she should first check what her Claude plan includes.